**A breakpoint that could never match**

Prompt caching on the Claude API works by matching a cache key, and a system message that has stopped rendering is never included in that key. A breakpoint placed on such a message would therefore be useless, so the API refuses it with "cache_control is not permitted on a turn-scoped system message". Explicit breakpoints go one step earlier, on the last block of the preceding user turn. Requests that use the top-level automatic caching field need no adjustment, because it skips these messages when selecting a breakpoint. The messages in question are turn-scoped system messages (`clear_at: "next_user_message"`), a beta enabled by `mid-conversation-system-clear-at-2026-08-21`.